# Exercise: predict the response in a Slack Enterprise Grid

**Setting.** Your organization has an active connection to a Slack Enterprise Grid, a group of workspaces under one company. Workspace North is set up in Claude Tag, meaning that a settings record exists for it. Workspace South isn't, and you own it only through the Grid. All requests go to the Claude Tag API, a beta for Claude Enterprise organizations only.

**Questions**

1. Do you own South, which nobody connected individually?
2. What does List Slack Channels return for South's Slack ID?
3. Does North get special treatment for being in a Grid?
4. Which API ID identifies the Grid?
5. A channel stored under the Grid's Slack ID shows a setting whose source is a `slack_workspace`, stored by an owner on the Grid. What does this Python call do when given that source's ID?

```python
client = anthropic.Anthropic()

workspace = client.beta.organization.claude_tag.slack_workspaces.retrieve(source_id)
```

**Answers**

1. Yes. An active Grid connection extends ownership to each workspace in the Grid that no other organization has connected.
2. `404`. The same status comes from filtering List Slack Workspaces by South's Slack ID and from looking up a South channel that isn't set up. All three persist until South is set up.
3. No. A Grid workspace that is set up behaves like any other workspace.
4. None does. The Grid isn't a resource of this API. Its Slack org ID, starting with `E`, is issued by Slack.
5. The request gets `404`. The channel does inherit settings stored on the Grid, and the source labels them `slack_workspace`, but Get Slack Workspace can't return them. Find them in claude.ai.